According to Andy Fang, DoorDash's co-founder, the challenge the company ran into in adopting AI came particularly with user-facing features. Unlike a platform change or a code migration, such a feature requires cross-functional buy-in: designs must be aligned and the product must solve the right problems. Fang told Boris Cherny on Office Hours that product review, ship review and design review had been put in place for good reason, but had become "a huge friction point" given how fast things were moving.